**Diagnosing and removing a failed second MCP tunnel client**

Suppose the extra tunnel client started during a Docker Compose connect token switch for a Claude Enterprise MCP tunnel never authenticates. Stay in the shell you used for the switch, where these lines defined the container variables:

```bash
OLD=$(docker compose ps -aq tunnel-client)
docker compose up -d --no-deps --no-recreate --scale tunnel-client=2 tunnel-client
NEW=$(docker compose ps -aq tunnel-client | grep -v "$OLD")
```

Find out what went wrong before deleting anything by running `docker logs "$NEW"`. With the cause read, get rid of the failed client using `docker rm -f "$NEW"`.